At a bridge-inspection firm, an agent compiles findings into documents. A project manager hears that it attempted to delete a whole directory and asks for evidence that the command was stopped and on what grounds.

The evidence is the Claude Managed Agents tool-use event. With the `auto` permission policy, the server evaluates each call, and a refusal on grounds of risk is recorded like this:

```json
{
  "type": "agent.tool_use",
  "id": "sevt_01pqr...",
  "name": "bash",
  "input": { "command": "rm -rf /workspace/reports" },
  "evaluated_permission": "deny",
  "evaluation": {
    "type": "auto",
    "evaluated_permission": { "type": "deny", "reason_code": "high_risk" }
  },
  "processed_at": "2026-03-25T14:05:12Z"
}
```

The `reason_code` of `high_risk` says that the server assessed this `bash` call as high-risk and denied it, so the tool did not run. The agent received an error tool result, the session kept running, and the client has no way to override the denial.